A supervising patent attorney reviews a colleague's first-pass memo on blocking patents and wants to know exactly what was searched and when. The `fto-triage` skill in the ip-legal plugin of Anthropic's claude-for-legal repository builds that record into its search step. Claude first reads `## Available integrations` in the practice profile to see what the user has connected.

When Solve Intelligence is connected, the skill tells Claude to run a preliminary patent search across the technical description and to note four details: the date of the search, the query used, the jurisdictions covered, and any date window, such as current in-force patents or recent published applications. If a patent-research MCP connector is available, such as Google Patents Public Datasets or a PatSnap export, Claude uses it. The search remains preliminary, and finding no blocking patent does not mean the product is clear.